A freelancer's booking tool crashes whenever a lookup of a Zoom call fails once, even though a second try often works. The partner-built Zoom plugin for Claude offers a sample wrapper around `getMeetingDetails`, its function that fetches a meeting over the REST API:

```javascript
async function getMeetingWithRetry(meetingId, maxRetries = 3) {
  for (let attempt = 1; attempt <= maxRetries; attempt++) {
    try {
      return await getMeetingDetails(meetingId);
    } catch (error) {
      if (error.response?.status === 429) {
        const retryAfter = error.response.headers['retry-after'] || 1;
        await new Promise(r => setTimeout(r, retryAfter * 1000));
        continue;
      }
      if (error.response?.status === 401 && attempt < maxRetries) {
        await refreshAccessToken();
        continue;
      }
      throw error;
    }
  }
}
```

The loop makes up to three attempts by default. It retries on HTTP 429 (rate limited) and on HTTP 401 (expired token) if attempts remain. Any other error, such as a 404 for an invalid meeting ID, is rethrown at once, so the freelancer's calling code still has to catch it.